**The one driver method where `ToolError` ends the run**

Raised from a browser action, `ToolError` becomes an error result and the run goes on. One method in a beta SDK browser driver behaves differently: any exception there, even `ToolError`, leads the SDK to raise `ToolsetUsageError` and halts the run. That method is called after each call that returns a result, whether the call succeeded, failed or was refused. Its report covers every open tab, with exactly one active if any are open. Python names it `_browser_state`, and TypeScript names it `browserState`.